**Claude Design moves into Claude**

Claude Design started at its own URL, claude.ai/design. Since September 16 it has also worked inside every Claude conversation, where it can use the user's context, files, and connectors. On October 8, 2026, Anthropic announced that it is folding the standalone site into Claude, explaining that running two versions slows down fixes for both. The standalone version stays at claude.ai/design until December 14, giving users time to move over.